The Attio integration for Claude includes seven tools that deal with records and attributes in the Attio CRM (customer relationship management system). Six concern records: `create-record`, `update-record`, `upsert-record`, `get-records-by-ids`, `list-records` and `search-records`. The seventh, `list-attribute-definitions`, concerns attributes. All seven names appear in the tool list on Attio's page in the Claude marketplace.